**Q: I thought every successful response on a Claude API message thread could be continued. Does that include one produced by server-side fallback?**

No. A message thread (the Messages API beta that keeps a conversation on the server, header `message-threads-2026-08-12`) keeps one model. When `usage.iterations` on a response contains a `fallback_message` entry, a fallback model wrote it and the API does not store it, so a continue request from its `id` returns a 404 `thread_not_found`.

Build the next request from your own copy of the history: the full conversation, including the fallback response and your next message, with `system`, `tools` and `"thread": {"type": "create"}`. Keep the server-side fallback beta header on that request. The SDK's thread helper handles this case the same way, so only hand-written loops need the check.